Andy Szybalski, co-founder and design lead of Cove, said the prompt behind Cove's visual AI workspace is complex because the large language model needs access to many commands for manipulating the workspace. Those commands include creating cards, editing text and adding columns to tables. "We need to be very prescriptive about syntax in some places while requiring extreme creativity in others," he said, adding that finding a model that excels at both was crucial. Cove selected Claude.